A platform engineer at a freight company faced a holiday change freeze: his remote servers had to keep their older Claude Code versions, while employees' computers were updating. He needed to know which servers would keep working.

For third-party (3P) deployments, Claude Desktop v20.3155.1 (2026-12-24) changed how far SSH hosts could lag behind Claude Code 2.1.358, until an update in January. The allowance depended on how the host got the program:

- Through the organization's own launcher, 2.1.345 or later still worked.
- In the folder for `sshHostProgramsPreinstalled`, 2.1.347 or later still worked.
- An organization's own mirror needed 2.1.358.

A server with 2.1.346 behind his launcher was therefore fine, while 2.1.346 in the preinstalled folder was too old. His mirror had no allowance and had to serve 2.1.358.